A graduate student in sociology has little programming experience. She needs the text of a few articles, some search results and details from a shopping page, and she assumes that she must first learn a set of special commands.

The Bright Data plugin is used through natural-language prompts in Claude Code, so she can describe each task in a sentence. Different wordings lead to different results:

- "Scrape https://example.com as markdown" fetches the webpage as clean text.
- "Search Google for 'best hiking trails in Colorado'" returns structured search results.
- "Get the product details from this Amazon URL" pulls structured data from a supported platform, and so does "Extract the Instagram profile data for @natgeo".

These examples come from the plugin's listing in the Claude marketplace. She keeps their shape and substitutes her own address, query or profile.